**What to check before launching on another git host**

Unpushed work won't reach a Claude Code self-hosted session, because the branch checked out in your terminal is cloned from your git host. Push it first. The clone targets `https://<host>/<owner>/<name>`, so authentication to that address must complete without prompting, and your network must allow traffic to the host. One setting also has to be off for repositories outside GitHub: the Anthropic git proxy, if the environment's runners use it. All of these serve the runner, the process you deploy to execute cloud sessions in a self-hosted environment, which is a public beta for Team and Enterprise plans.